Entry bundles in the Access Transparency transparency log (beta) hold the leaf fields of each event, meaning the event fields serialized into the log, and they last as long as the log does. The log has no expiry. Anthropic deletes no entries, even after the organization itself is deleted, because removal is the change the log is built to detect. Customers cannot delete or amend an entry either, as the endpoints are read-only. The Compliance API Activity Feed differs: Access Transparency events there follow its 6-year retention.